**I'm building one client wrapper for Claude Platform on AWS and Claude Models on Google Cloud (Anthropic managed). Can a single workspace header cover both?**

The two platforms name the workspace in different places, so your wrapper needs a branch for each. A request to Claude Platform on AWS names its workspace in the `anthropic-workspace-id` header:

```
anthropic-workspace-id: wrkspc_01JwQvzr7rXLA5AGx3HKfFUJ
```

A request to Claude Models on Google Cloud (Anthropic managed) names its workspace in the base URL instead. In practice, switching workspaces on AWS means changing a header value, and switching on Google Cloud means changing the base URL that the client calls. On both platforms, the cloud provider's identity and access management (IAM) decides whether the caller is allowed to use the API in that workspace.